**Letting Claude see a hook's rejection reason and carry on**

A `PostToolUse` hook in Claude Code can reject something and give a reason. If you want Claude to receive that reason and keep going in the same turn, version 2.1.139 supplied the switch on May 11, 2026. It was a config option on the hook named `continueOnBlock`, and `true` was the value that turned the behavior on.